Four choices are put to the user when legal research coverage looks thin for a jurisdiction or rule during a SaaS agreement review. The query can be broadened, another research tool can be tried, the point can be flagged as unverified with work stopping there, or the web can be searched. Web results carry the tag `[web search — verify]` and should be checked against a primary source before reliance. This menu is scripted in saas-msa-review, a skill in Anthropic's claude-for-legal repository.